Two installs exist side by side while an MCP tunnel in Claude Enterprise switches certificate options, and they have to be kept apart. The old install's files shouldn't be overwritten, and you later remove the old install using its own name and directory. Every step and command for the replacement has to refer to the replacement. For these purposes, the second install gets a new directory and another install name.